Nadia, a consultant taking over a client's setup, wants one command that shows which encryption keys and storage buckets a Google Cloud project has set for Claude on Google Cloud's Agent Platform, region by region. Her draft puts the project's ID in the URL.

The Claude API's Get Google-Managed Project Data Controls endpoint returns the keys, the buckets and each region's status:

```bash
curl https://api.anthropic.com/v1/organizations/providers/google/projects/$PROJECT_NUMBER/data_controls \
    -H 'anthropic-version: 2026-10-21' \
    -H 'anthropic-beta: google-managed-data-controls-2026-09-01' \
    -H "Authorization: Bearer $ANTHROPIC_API_KEY"
```

Her draft needs a correction: the path takes the project number, such as `123456789012`, not the project ID. The endpoint is in beta, so requests must send `google-managed-data-controls-2026-09-01` in the `anthropic-beta` header. The organization making the call must also have proved that it owns the project.